**Q: My sandboxed downloader reads in bursts with pauses between them. I believe srt only cuts transfers that have really stalled. Is that so?**

Yes. With `tlsTerminate`, Anthropic Sandbox Runtime (srt) closes a tunnel 300 to 360 s after anything last moved, in three situations: its request is not all in, its request is held back for an upstream that takes no more of it, or its client does not take what is queued for it. A client that keeps reading, slowly or in bursts, loses nothing. One threshold matters, though. Reading shows up as the kernel's send buffer frees, up to a megabyte or two at a time, so a client taking less than about 5 KB/s of a response larger than the kernel's buffers hold counts as stopped.